On her laptop, Mei's budgeting widget shows a fallback typeface that doesn't match the Figma design she started from. She is wondering how the right font will ever reach users once the widget runs in their Claude conversations.

Her widget is an MCP App, an interactive interface displayed inside a Claude conversation. The MCP Apps Figma Community File uses two fonts, Anthropic Sans and Anthropic Serif. When an MCP App runs inside Claude, the host client provides Anthropic Sans at runtime through style variables, which are CSS custom properties that the app receives automatically.

Local development is different, because Claude isn't there to supply the font. For that case, Mei downloads and installs the fonts from brand.anthropic.com/typography, so her local preview has them. Inside Claude, she references the host's style variables to get Anthropic Sans.